**Anthropic sales team: role in HIPAA readiness**

The Anthropic sales team (https://claude.com/contact-sales) is the contact for an organization that needs HIPAA-ready Claude API access under a negotiated or custom Business Associate Agreement (BAA). On this path, Anthropic executes the BAA and enables HIPAA readiness for the organization. The alternative, enablement in the Claude Console, uses Anthropic's standard BAA. Neither path is available if Anthropic has a record that the organization doesn't process protected health information.